An opt-in setup, where nothing is on until it is listed, suits an agent that only inspects files. Claude Managed Agents (beta) supports this in its built-in toolset `agent_toolset_20260401`. A baseline disables every tool, and individual `configs` entries take precedence over it to enable the few that are needed. The object that holds the baseline is `default_config`, with `enabled` set to `false`:

```json
{
  "type": "agent_toolset_20260401",
  "default_config": { "enabled": false },
  "configs": [
    { "name": "read", "enabled": true },
    { "name": "glob", "enabled": true },
    { "name": "grep", "enabled": true }
  ]
}
```